# Decision Guide: Which `product` Value Holds the Cost?

In the legacy Claude Enterprise report `GET /v1/organizations/analytics/user_cost_report` (scope `read:analytics`), the `product` field names the surface that produced a row's cost. It stays null until you add `group_by[]=product`, and a grouped row can still be null when its usage cannot be attributed to a known surface. Some unattributed usage is reported as "other".

Values include `chat`, `claude_code`, `cowork`, `office_agent`, `claude_in_chrome`, `claude_design`, `claude-tag`, `chat_cowork_unified`, `claude_meetings` and `science`. Note the hyphen in `claude-tag`, which is Claude Tag, the Claude product in Slack. `cc_security_autopatch` labels work that Claude Security runs for the organization.

**Looking for chat or Cowork cost?** Ask whether the member has Chat and Cowork unified turned on, which puts Cowork's features inside claude.ai chat. If so, their chat and Cowork usage is under `chat_cowork_unified` rather than `chat` or `cowork`. Filtering on that value is accepted only where Chat and Cowork unified is available.

**Looking for Claude Meetings cost?** Ask who the work ran for.
- Work run for the organization rather than for a user account is `claude_meetings`. Some of it is reported under `claude_code` instead, including work from before the organization's reports began to show `claude_meetings`.
- Other Claude Meetings usage, such as Claude using a member's connectors in a meeting, counts as that member's own usage and not as `claude_meetings`.

**Looking for Claude Science cost?** `science` is Claude Science. Use of the Claude Science plugin in chat and Cowork can land under `chat`, `cowork` or `chat_cowork_unified` instead.

**Looking for all cost by product?** This report covers only cost attributed to a user account. Call `GET /v1/organizations/analytics/cost_report` with `group_by[]=product` for the complete view.